# How to clean up local records when a Managed Agents memory store is deleted (Python)

An application that keeps its own records about Claude Managed Agents (beta) memory stores can remove them when a store goes away.

**1. Register in the right workspace.** Open the Claude Console Webhooks page, `platform.claude.com/settings/webhooks?workspace=default`, and use the workspace picker, because an endpoint belongs to a single workspace. An endpoint consists of a URL, the `data.type` values it subscribes to and a signing secret, and it receives nothing outside its subscriptions.

**2. Pick the event types.** The memory choices are `memory_store.created`, `memory_store.archived` and `memory_store.deleted`. There is nothing finer: individual memories and memory versions produce no webhooks. If you take `memory_store.created`, expect it also for stores that an Anthropic-operated process clones from yours.

**3. Verify and handle.** Run `pip install "anthropic[webhooks]"` and set `ANTHROPIC_WEBHOOK_SIGNING_KEY`, which the client picks up from the environment. `purge_local_records` is your own function.

```python
from flask import Flask, request
import anthropic
import standardwebhooks

client = anthropic.Anthropic()
app = Flask(__name__)


@app.route("/webhook", methods=["POST"])
def webhook():
    try:
        event = client.beta.webhooks.unwrap(
            request.get_data(as_text=True),
            headers=dict(request.headers),
        )
    except standardwebhooks.WebhookVerificationError:
        return "invalid signature", 400

    if event.data.type == "memory_store.deleted":
        purge_local_records(event.data.id)
    return "", 200
```

**4. Purge everything under the store.** The delete cascades to memories and memory versions, and this one event stands for the whole cascade. The handler makes no fetch, since the object is gone and the event is final.

**5. Account for archived stores.** Deleting a store that was already archived still emits `memory_store.deleted`, so the cleanup runs. Archiving such a store again emits nothing.